# Worked example: read-only GitHub access in Claude

Priya is an Owner on a Claude Team plan. She wants members to use GitHub's remote MCP (Model Context Protocol) server through a custom connector, limited to the tools that only read.

**First attempt.** She enters a GitHub MCP server URL ending in `/readonly`. Read-only URLs, like toolset URLs such as `https://api.githubcopilot.com/mcp/x/issues`, need a GitHub App that she registers herself. That means setting `https://claude.ai/api/mcp/auth_callback` as the callback URL, generating a client secret, and installing the App on each organization or account whose repositories members need, with an admin's approval for each organization. She would then enter the client ID and the client secret under her own OAuth client. Skipping the secret isn't possible, since GitHub won't issue a token without it and sign-in would fail.

**Second attempt.** To avoid registering an App, she uses the base URL, where members sign in through a client that Anthropic has already registered with GitHub. She adds a request header by choosing **Custom header**:

```
Server URL:   https://api.githubcopilot.com/mcp/
Header name:  X-MCP-Readonly
Header value: true
```

GitHub's server now restricts the connector to its read-only tools, and the limit applies to everyone who uses that connector.

**A different starting point.** Suppose the GitHub connector had already been added and Priya's colleague Sam wanted to keep Claude away from write tools. Sam can open the connector's page, go to **Tool permissions**, and set those tools to **Blocked**. Each person makes that setting individually.